PrivCo Data, a plugin in the Claude marketplace for PrivCo private-company intelligence, lists two included components. The first is Privco Data MCP, an MCP (Model Context Protocol) server, which the listing marks with "Runs on your computer". The second is a skill named privco-mcp-search, which instructs Claude in the correct use of the PrivCo MCP tools for company, people and funding queries.